**Does the Privacy Policy cover us or not?**

An operations lead at a furniture retailer on the Team plan hears two claims in one meeting. One colleague says Anthropic's Privacy Policy describes how personal information is handled for their organization, and another says it does not apply at all.

Each is partly right, because the answer depends on Anthropic's role. The Privacy Policy, at https://www.anthropic.com/legal/privacy, describes how Anthropic collects, uses and shares personal information when it acts as a data controller in providing Claude services to an organization. Where Anthropic acts as the data processor for use of Claude for Work (Team or Enterprise plans), that policy does not apply, and neither do the Consumer Terms of Service.

Use of the retailer's accounts is governed by its agreement with Anthropic, and the organization's Primary Owner is the contact for details.